Tomás is writing a small HTTP wrapper for his logistics company's calls to the Claude API. One method removes a customer's user profile, and he is deciding which extra headers the method should let callers set and whether any of them must be mandatory.

For the Delete User Profile endpoint, `DELETE /v1/user_profiles/{user_profile_id}`, which sits in the beta part of the API reference, three headers are listed, and each one is optional. `anthropic-version` takes a string. `anthropic-beta` takes an array of `AnthropicBeta` values. `anthropic-workspace-id` takes a string. Tomás can therefore model all three as optional arguments.

The documented curl examples do set `anthropic-version: 2026-10-21`, and the Claude Platform on AWS example also sends `anthropic-workspace-id`. Whatever headers a caller picks, the application should stop sending the profile's ID before deleting it.